**My block rule checked three conditions and the call still got through**

*I required the tool name, the toolset name and `type` to all match, to cut false positives.*

That strictness is the leak. A deny rule needing several matches fails whenever one value differs or is absent, and in Inference hooks (Claude Enterprise only) `tool_info` fields can be omitted and values can vary. Deny a tool call frame when any single value matches. Also scan the whole `input`, which works however the tool is labeled. In Python, with your own sets and scanner:

```python
deny = (block.get("tool_name") in BLOCKED_NAMES
        or block["tool_info"].get("toolset_name") in BLOCKED_TOOLSETS
        or has_sensitive_text(json.dumps(block.get("input"))))
```